**After several rounds of tuning, I want the eval report from the claude-api skill to show everything that differs from my starting point. Which files drive that view, and how are they named?**

That view is the cumulative diff versus the baseline, and it depends on before/after snapshot pairs. Each non-baseline variant directory should hold one pair for every file you edited, named `<name>.before.<ext>` and `<name>.<ext>`. If `v4` edited a system prompt and a tools file, the directory would include:

```
v4/system_prompt.before.txt
v4/system_prompt.txt
v4/tools.before.json
v4/tools.json
```

Without these pairs the report has no cumulative vs-baseline diff. They are a separate requirement from `change.patch`, the unified diff that supplies the diff view in the Harness Changes panel.